**The remove-each-kept-change stage**

"Remove each kept change once" is a closing stage of a measured latency-optimization search, in which many changes to a Claude API workload are weighed on an eval. After the results are chosen, every change that was kept, prompt caching included, is switched off once in the same passes that run the result, which shows what it contributes. Sweep settings are covered too. If the result uses a different model, effort, thinking or fast mode setting than the baseline (the current setup), that setting counts as a kept change, and removing it means restoring the baseline's value.